**I added a Claude Code marketplace using a link straight to its `marketplace.json`. The entries use clean paths like `./plugins/my-plugin`, so why won't anything install? I thought relative paths always worked.**

They don't work in a marketplace added that way. From a direct URL, Claude Code downloads only the `marketplace.json` file, so no local plugin files exist for a relative path to name. Claude Code refuses the entry, and `claude plugin install` says its path `does not stay inside the marketplace directory`.

You have two ways forward. Ask the marketplace author to use another plugin source for those entries, or add the marketplace from its git repository instead of the direct URL.